Does anyone's line look wrong, and can the business afford the total? An owner approving payroll asks those two questions, in that order, according to the design principle behind the run sheet in the payroll-prep skill of Anthropic's Small Business plugin. The principle also decides what stays off the sheet. Content that helps with neither question is treated as clutter, on the reasoning that extra material makes the owner skim the page less carefully.